Plugins come included with Claude Cowork on Team and Enterprise plans, and they follow the same admin toggle as Cowork itself. That toggle is **Enable for your organization**, under **Cowork** in **Organization settings > Cowork**, which an Owner or Primary Owner can change. No separate setting exists for managing plugin access within Cowork.